A paraplanner sees that a platform gave an estimated worth for a client's fund holding, with a date beside it. It looks close enough to fill an empty column, and she wonders why the brief left the column alone.

In Anthropic's Claude for Financial Advisors plugin, the `alts-brief` skill does not substitute a figure returned under a different name for a column's metric. An estimated position value does not go under NAV (net asset value), and a purchase amount does not go under Commitment. The figure appears on the fund's line under the table, under the platform's own name for it and with the platform's date, while the column stays "not available".

The date belongs to that figure alone. A "NAV Date" beside an estimated position value dates that value, and is neither a NAV's as-of date nor the row's As-of Date.